Tracy AI Interviewer, Qode's AI interviewer in the Claude marketplace, begins every invitation and every interview with a notice that the participant is speaking with an AI. The notice is fixed. The host, meaning the person who sets up the interview and invites participants, cannot remove it.